**Q: Passing tests doesn't mean the design is any good. Does anything review the quality of the code that `modernize-transform` produces?**

Yes. Step 5 of the `modernize-transform` command in the code-modernization plugin for Claude Code is an architecture review. Claude spawns the architecture-critic subagent, which reviews the new code against best practice for the target stack, the technology that the module was rewritten into. The feedback is then split by severity. Claude applies the HIGH-severity feedback and lists the rest in the module's transformation notes, `TRANSFORMATION_NOTES.md`. This review comes after the tests in Step 3 and the notes in Step 4.